**One shell command from PDF on disk to Claude request**

Text extraction from a scan can be requested without writing SDK code or encoding anything by hand. The `ant` CLI reads the PDF when its path appears after an `@` in a structured flag, and converts the binary contents to base64. The user message below pairs the file with an instruction and goes to `claude-opus-5-6` with a 1024-token limit:

```sh
ant messages create --model claude-opus-5-6 --max-tokens 1024 --message '{role: user, content: [{type: document, source: {type: base64, media_type: application/pdf, data: "@./scan.pdf"}}, {type: text, text: "Extract the text from this scanned document."}]}'
```

What makes it work is an `@file` reference in the `data` field of a `document` block.